# Project tags in Claude Enterprise: the basic model

Organizations often track work by codes of their own, such as a work breakdown structure (WBS) code, a charge code, or a client-matter number. Project tags let a Claude organization attach those codes to its projects and then see most of the spend in those projects by tag, either in organization settings or through the API. The unit of tagging is the project, so anything done outside a project carries no tag.

Two pieces make up the feature. The *tag* is the category being reported on, for example `cost_code` or `client_matter`. The *value* is the specific code, for example `CC-1042`. A project holds exactly one value for each tag and can have as many as 16 tags.

Responsibilities are split across four levels of access:

| Task | Who can do it |
|---|---|
| Create tags and manage their values | Primary Owner, Owner, or a custom role with Owner access |
| Set a project's tags | Anyone with "Can edit" access to that project |
| View spend by tag | Primary Owner, Owner, or a custom role with Analytics view and Billing view access |
| Create API keys | Primary Owner |

The feature is in beta on Claude Enterprise plans. Eligible organizations have it automatically, with no setting to switch on, and begin by creating a tag. An organization is not eligible if it has a HIPAA configuration, customer-managed encryption keys (CMEK), zero data retention (ZDR, including ZDR for Claude Code), minimal data retention, or data stored outside the US. Organizations that route Claude Desktop through their own model provider are also excluded.